**Credentials for a managed MCP server versus the inference provider**

An administrator of Claude Desktop on 3P may need short-lived credentials in two places, and each place has its own key. For an MCP server deployed through `managedMcpServers`, the key is the per-server `headersHelper`. For the connection to the inference provider, and for nothing else, the executable that supplies the token is named in `inferenceCredentialHelper`.